**A browser prompt while only planning**

Owen asked Claude Code to outline a redesign of a checkout page in plan mode, with Chrome connected. Claude wanted to look at the live page, and a permission prompt appeared before a new tab opened. Owen suspected a misconfiguration.

The prompt is expected. In plan mode, Claude Code asks permission before Claude records a GIF or opens a new browser tab. Two other browser tool calls also prompt: a `tabs_context_mcp` call when it sets `createIfEmpty`, and a `browser_batch` call that includes any of these actions.

One exception covers the GIF-recording and new-tab calls. They run without a prompt in an interactive CLI session where bypass permissions mode is available and feature-flag fetching is off, and both conditions must hold. Owen's session did not meet them, so he approves the prompt and Claude opens the tab.